**Credentials failed for one worker during a workflow run. When does that sort of failure actually bring the whole run down?**

Two further things have to happen. In Claude Managed Agents (beta), a failure in something the session depends on, such as credentials, the model, an MCP server, or billing, puts a `session.error` on the failing thread's stream. That event alone doesn't end a workflow run, the execution of the multi-agent program your agent wrote. The run ends only if the failure makes one of its threads fail and the workflow lets that end the run. In that case the result is an error of type `program_error`. Keep tracking the run until its `workflow_run.status_ended` event arrives.